The three adoption gates in an eval-driven cost-reduction search for a Claude-powered app carry the names quality band, cost margin and mechanism. They are registered before round 1, ahead of any results. Every candidate change, whether a prompt edit, an effort cut or a model swap, has to pass all three. A candidate that clears only two of them is not adopted, whichever two they are.